**Troubleshooting: the AI's regulatory summary does not fit my business**

*Applies to research done with the method taught in Claude Academy's AI Fluency for Small Businesses course.*

**Symptom.** You asked an AI about a regulation and received a summary, but you cannot tell how it relates to your own operation.

**Diagnosis.** Apply Discernment, the course's name for judging what the AI returned and feeding that judgment forward. Discernment critically evaluates the quality, relevance and bias of the output. It also evaluates the collaboration itself, which includes asking whether your prompt gave the AI enough context to be useful.

For research on regulations, the course names specific problems to look for:

| What to check | Action |
|---|---|
| A perspective is missing, such as the effect on businesses of your size | Note the gap |
| Information seems outdated | Flag it |
| Information is overly general | Flag it |
| Rules from different jurisdictions are conflated | Flag it |

**Fix.** Carry your notes into a new prompt. The course describes fluent AI use as the Description-Discernment loop, in which you state what you want, the model answers, you work out what is useful, and you state your request again with more precision. The loop is iterative, so each response supplies material for refining the prompt that follows it.

Suppose the summary mixed state and federal rules and never mentioned small firms. A refined prompt could read:

```
Your summary combined state and federal rules. Separate them, and
explain how each one affects a business with five employees.
```

Judge the new response with the same checks, and refine again if gaps remain.